**Claude returned a 500 and the SDK didn't try again, though 5xx is supposed to be retried. What could explain that?**

Look at the response headers for `x-should-retry`. Its value is `true` or `false`, and whenever it's present the SDK follows it instead of its default rule. A 500 with `x-should-retry: false` isn't retried.

The default rule applies only when that header is absent. In that case the SDK retries connection errors, timeouts, and the statuses 408, 409, 429, and 500 and above.

Two other things are worth checking. The Go SDK retries some create methods in fewer cases than this, so the language and method matter. A client whose retry option (`max_retries`, or your language's spelling of it) is `0` has retries turned off altogether.